**Q: Can cranking up effort on Claude Opus 5.5 get me to Fable 5.2-level coding results, and what does it cost?**

It did in Anthropic's measurement on 463 of the 478 problems in its SWE-bench Pro subset, those whose reference solutions also pass with no network access. These scores aren't comparable to the public leaderboard.

| Model | Effort | Solved | Cost per solved task |
| --- | --- | --- | --- |
| Claude Opus 5.5 | `medium` (default) | 93.1% | $0.22 USD |
| Claude Opus 5.5 | `high` | 95.5% | $0.30 USD |
| Claude Opus 5.5 | `xhigh` | 96.5% | $0.75 USD |
| Claude Fable 5.2 | `high` (Messages API default) | 96.3% | $1.39 USD |

At `xhigh`, Opus 5.5 drew level with Fable 5.2 at `high` for a little over half the cost.